The Unreal "Versioning and Compatibility" reference belongs to the partner-built Zoom plugin for Claude, kept in the GitHub repository anthropics/knowledge-work-plugins under `skills/meeting-sdk/unreal`. Under its heading "Observed Versions", it recorded the local Zoom Meeting SDK package for Unreal Engine as version `v6.1.5.43366`, paired with Unreal Engine `v5.4.3` (written as `UE v5.4.3`). The package name it noted was `zoom-meeting-sdk-unreal-engine-6.1.5-full`. These values describe the local package that was observed when the reference was written.